`https://API.githubcopilot.com/mcp` and `https://api.githubcopilot.com/mcp/` count as the same Model Context Protocol (MCP) server in Claude Managed Agents (beta), because they differ only in host casing and a trailing slash. A default port would be ignored too. Changing the path or subdomain, or using a non-default port, prevents a match. These results come from URL normalization, which is applied to both the vault credential's `mcp_server_url` and the agent's server `url`: scheme and host are lowercased, and trailing slashes and default ports are removed.